**Where to register an EKS workload with Anthropic**

The Kubernetes side is finished for a library's catalog-tagging job: its EKS pod mounts a signed service-account token. What the developer lacks is a way to make the Claude API accept that token as proof of identity.

Workload Identity Federation (WIF) covers this, because it lets an AWS workload authenticate by exchanging an OIDC identity token. In the Claude Console, open the Workload identity page at `platform.claude.com/keys/workload-identity`, click **Connect workload**, and pick the **AWS** tile. A wizard then does three things: it registers the cluster as a federation issuer, creates an Anthropic service account, and creates a federation rule that maps matching tokens to that account.

You need permission to create all three resource types in your Anthropic organization. A developer who prefers scripted setup can send the same values to the Admin API instead of using the wizard.